Agemo is an internal user of CodeWords, the AI workflow automation platform it builds on Claude. The company creates automations with it for its own product, operations and marketing workflows, which replaces manual processes and reduces its reliance on SaaS tools. Agemo also uses AI to draft emails for new feature launches and to push code for review.